A product manager changed her digest's settings at two in the afternoon and does not want to wait until tomorrow morning to learn whether it still works. The Daily brief quickstart (anthropics/claude-quickstarts, built on Claude Managed Agents) says to check a run with `scripts/run.sh` instead of waiting for the schedule.

The script prints three things: the `session.error` events, the agent's last message, and the run records kept in the state store. A source that the agent could not read shows up among the error events. For example, `mcp_authentication_failed_error` naming `github` tells her that GitHub was unreadable.

To watch a run as it happens, she can follow the session live by its ID:

```
ant beta:sessions connect <id>
```

Manual runs also work while the deployment is paused.